**The first content block isn't my answer anymore on Claude Haiku 5.5**

*My code grabs the first block of the response and displays it. After migrating I sometimes get a thinking block there, and I never asked for thinking.*

Adaptive thinking is on by default for Claude Haiku 5.5, so a response can open with thinking blocks even if the request never mentions `thinking`. A thinking block is a content block for the model's reasoning, separate from the answer. Stop relying on position: look at each block's `type` field and pick out the blocks you need that way.

If your application uses tools, don't discard or edit these blocks. When you send tool results to Claude Haiku 5.5, pass the `thinking` blocks back exactly as you received them.